The backend of a piano-practice companion reaches Claude through Amazon Bedrock (bedrock-runtime). Its developer hand-trims old practice chats and would rather have Claude summarize them on command, ideally with a Claude Mythos model.

On-demand compaction does this: a request with the `compaction` parameter returns a summary block that replaces earlier messages. On bedrock-runtime it is in beta through the InvokeModel API, and the beta, `compact-2026-09-04`, is sent in the request body.

The choice of Mythos version matters. Claude Mythos 5.1 and 5.2 are on the bedrock-runtime list, while Claude Mythos 5 and Claude Mythos Preview are not. The other listed models are Claude Haiku 5.5; Claude Sonnet 4.6, 5, 5.5 and 5.6; Claude Opus 4.6, 4.7, 4.8, 5, 5.5 and 5.6; and Claude Fable 5, 5.1 and 5.2.